A matching email address doesn't always permit an immediate link in sign-up from a connector (signing in with Claude, in beta on Claude Platform). When the address from the Claude sign-in belongs to an existing account that the person must log in to first, keep Claude's authorization request and ask for a new login. A login to that matching account lets you link it and continue at your permission screen. A login to any different account must not be linked.